When a ski season ends, a resort's guest-concierge agent is supposed to clean up after itself. Its sandbox script looks up the finished session and then removes the stored notes for that season, using one key from the resort's own Claude organization for both steps.

Those two steps get different treatment in Claude Managed Agents (beta, header `managed-agents-2026-04-01`) when the cloud sandbox has `limited` networking:

| Claude API call from the sandbox | Key from the session's organization | Key from another organization |
| --- | --- | --- |
| Delete a memory store | Fails | Fails |
| Read a session | Not affected | Fails |

The session's organization is the one that runs the session, with all of its workspaces. With the resort's key, the session read is unaffected, but the memory store deletion fails whichever organization owns the key. The developer should move the deletion out of the sandbox.